calculate-properties is a component of the Timebase Atlas plugin on the Claude marketplace that adds calculated properties to a Timebase Atlas domain or library. Per the listing, it writes a function, meaning a typed signature with a C# body. It then wires that function to a property with a Calculated strategy in an instance map (a `.map.json` definition that populates a domain with instances) and compiles.